**Q: How do I dial reasoning depth up or down on Claude 4.7? I was going to pass `enabled` with a token budget like I did on older models.**

That request would fail. Extended thinking, the mode selected by `thinking: {"type": "enabled"}`, isn't supported on Claude 4.7 and later models, and the Claude API responds with a 400 `invalid_request_error`:

```text
"thinking.type.enabled" is not supported for this model. Use "thinking.type.adaptive" and "output_config.effort" to control thinking behavior.
```

The message names the two controls you need. Set the thinking type to `adaptive`, then pick an effort level in `output_config`:

```json
{
  "thinking": {"type": "adaptive"},
  "output_config": {"effort": "high"}
}
```

On Claude 4.7, effort is the dial you adjust in place of `budget_tokens`.